**Our PHP code never sets a beta header by hand; it just calls `$client->beta->files`. So we're already off the Files API beta, correct?**

That depends on your SDK release. Earlier releases of the Claude SDKs send `files-api-2025-04-14` from the beta namespace on their own, even when you pass no beta names. For PHP, `$client->beta->files` stopped sending it in release 0.45.0; on anything older, you are still getting beta response shapes.

The reliable way to shed the header is to call the stable namespace, which in PHP is `$client->files`. The equivalents are `client.files` in Python, TypeScript and Ruby, `client.Files` in C# and Go, and `client.files()` in Java and Rust. Staying on the beta namespace drops the header only on releases that no longer send it.